The `session` skill in the law-student plugin of Anthropic's claude-for-legal repository closes each study session with a report. It gives the score as X/N with a percentage, lists the missed questions with subtopic tags, names the weak subtopics in that session, and states what the study plan now recommends next. A comparison with the pattern of prior sessions on the same subject is added only if the history holds 2 or more prior sessions.